The `/case-brief` skill, which ships in the law-student plugin of Anthropic's claude-for-legal GitHub repository, helps students build case briefs but does not tell them what is on the exam. This appears in the skill's list of things it does not do. The advice it offers in place of a prediction is to brief every case, worded as "Brief everything; the exam will surprise you."